**Q: My understanding is that even if Claude Cowork runs remotely, you still need the desktop app for anything touching the local machine. Correct?**

Yes. The Claude Cowork desktop app remains required for local file access, browser use and computer use, because those capabilities reach the local machine directly and need the app to do so. Anthropic Deputy CISO Jason Clinton explains in "Zero risk isn't the job: a CISO's guide to agentic AI" that the full system surface is therefore two-part. One part is an execution environment, possibly remote, that handles orchestration, MCP calls (calls to connectors) and outbound network requests. The other part is a local bridge that provides file and screen access.